**Working with no matter selected**

Sometimes a multi-client practitioner wants to work at practice level, without any single client's matter being active. Anthropic's employment-legal plugin, published in the claude-for-legal repository, records that state in the practice-level CLAUDE.md by giving `Active matter:` the value `none — practice-level context only`. Claude's instructions are to make that edit and get the user's confirmation. The subcommand that does it is named after the value's first word:

```
/employment-legal:matter-workspace none
```